"What does one migration run cost us?" asks the manager of a team whose agent converts old database scripts. The developer has token totals from a test on Claude Managed Agents: one hour of running time on Claude Opus 5.6, with 50,000 input tokens and 15,000 output tokens.

Claude Managed Agents bills tokens and session runtime, so the estimate has three parts. Multiply each token count by its per-million rate and divide by 1,000,000, then add hours in `running` status times $0.08 USD. In Python:

```python
input_cost = 50_000 * 4 / 1_000_000    # $0.20
output_cost = 15_000 * 20 / 1_000_000  # $0.30
runtime_cost = 1.0 * 0.08              # $0.08
total = input_cost + output_cost + runtime_cost  # $0.58
```

The $4 and $20 rates belong to Claude Opus 5.6. Another model needs its own rates, and this $0.58 USD total assumes no prompt caching.